**Reviewing a teammate's `ant` script: anything wrong with the workspace part?**

*It was written for the Claude API and passes `--workspace-id`. He added `--google-cloud-project` to aim it at Claude Models on Google Cloud (Anthropic managed) and says the CLI drops whatever doesn't apply.*

The CLI doesn't drop this one. If `--workspace-id` or `ANTHROPIC_WORKSPACE_ID` is set, `ant` still sends the value as an `anthropic-workspace-id` header, and requests to this offering must not carry that header. Here the workspace ID is part of the URL.

Ask him to remove the flag and leave the variable unset. The workspace goes in `--google-cloud-workspace-id`, or in the environment:

```bash
unset ANTHROPIC_WORKSPACE_ID
export ANTHROPIC_GOOGLE_CLOUD_WORKSPACE_ID=my-workspace-id
```